**Tool runners without `compaction_control`**

`compaction_control`, the parameter for client-side compaction (SDK-driven summarizing of conversation history), was removed from the Python SDK for the Claude API in v1.0. The Python tool runner in v1.0 and later therefore does not support it. The C#, Go, Java and PHP SDKs each include a tool runner too, but none of them supports client-side `compaction_control`. All five tool runners work with server-side compaction at a token threshold, requested through the `compact_20260112` edit in `context_management`.